**I'm fairly new to Spark and my SQL is shaky. If I use Oracle's AI Data Platform plugin in Claude Code, can I just ask in English, and how would it know anything about my catalog?**

You can ask in English. According to its listing in the Claude plugin marketplace, the Oracle AI Data Platform Workbench Engineer Agent turns plain English into accurate Spark SQL. The same listing answers your second question: the plugin discovers your catalog into what it calls a grounding cache. The exact wording is "Discovers your catalog into a grounding cache, turns plain English into accurate Spark SQL". The word "accurate" is the listing's own description of this Oracle-made Claude Code plugin.